Single-number grading is a pitfall when the eval set for a Claude app contains labeled positive and negative cases. A variant can lead on accuracy while having traded recall (the share of real positives found) for precision (the share of flags that were right), or while having shifted the false-positive rate (the share of negatives wrongly flagged). One collapsed score conceals both changes, so these metrics should be reported separately.